To show different text instead of a message's delta (the `delta` string passed to the hook), a TypeScript Agent SDK hook returns the substitute. There are two ways to keep the original on display: leave the field out, or hand the same delta back. The substitute is carried by `displayContent` in the `hookSpecificOutput` of a `MessageDisplay` hook.

```typescript
{
  hookEventName: "MessageDisplay";
  displayContent?: string;
}
```